**Organization name missing from the Claude Desktop sign-in screen**

Users may find that the sign-in screen of Claude Desktop 2.7032.0 or later lacks their organization's name until the configuration finishes downloading. The name is normally part of the configuration that the device saves from the Enterprise Admin Console, but a trimmed copy omits it. The trimming comes from a switch on the **Telemetry & updates** page under **Desktop 3P**, named **Keep only your organization ID and restrictions on disk**.